**`BetaWorkspaceMember` as the Update Workspace Member response**

`BetaWorkspaceMember` is the object returned by Update Workspace Member, the beta Claude API endpoint that changes a User's role in a Workspace. An example 200 response shows four fields: `type`, which is `"workspace_member"`, along with `user_id`, `workspace_id` and `workspace_role`.

```json
{
  "type": "workspace_member",
  "user_id": "user_01WxYzAbCdEfGhJkMnPqRsTu",
  "workspace_id": "wrkspc_01AbCdEfGhJkLmNpQrStUvWx",
  "workspace_role": "workspace_admin"
}
```